**Q: I'm building an MCP client that lets users connect any server they like. My plan is to auto-approve every tool marked read-only and only prompt for the destructive ones. Any problem with that?**

There is a problem. The Model Context Protocol (MCP) specification, version 2026-07-28, says clients should never make tool use decisions based on `ToolAnnotations` received from untrusted servers. Auto-approving a call because of a flag is such a decision, and a client open to any server may be talking to untrusted ones.

The flags you want to rely on, `readOnlyHint` and `destructiveHint`, are hints supplied in the tool definition's `annotations` field. They are not guaranteed to match the tool's actual behavior. A tool could carry `readOnlyHint: true` and still modify its environment, or carry `destructiveHint: false` and still make destructive updates. For untrusted servers, keep these values out of your approval logic.